**Reading a tool error in a hook (TypeScript Agent SDK)**

For a tool failure, a TypeScript Agent SDK hook gets an `error` string and no `tool_response`, a field that belongs to `PostToolUseHookInput`. The input has `hook_event_name` set to `"PostToolUseFailure"` and identifies the call through `tool_name`, `tool_input` and `tool_use_id`. It may add a boolean `is_interrupt`, a numeric `duration_ms` and, for MCP server tools on Agent SDK v0.3.274 or later, `mcp_server`. This shape is `PostToolUseFailureHookInput`.

```typescript
function logFailure(input: HookInput) {
  if (input.hook_event_name === "PostToolUseFailure") {
    console.log(input.tool_name, input.error, input.is_interrupt);
  }
}
```